Priya maintains a help bot that answers questions from her company's internal documents. After each change she reads the answers by hand and decides whether they feel right, which gives her no number to compare between versions.

The Claude Cookbook guide "Retrieval augmented generation" (published July 2, 2024) handles this with an end-to-end evaluation. A Claude judge model compares each Generated Answer, produced by the pipeline, with a Correct Answer, the reference for that question. The judge returns its verdict as XML, with its reasoning followed by true or false:

```xml
<content>
<explanation>...</explanation>
<is_correct>true</is_correct>
</content>
```

The `is_correct` value gives Priya something to count, and `explanation` tells her why. The recorded run used Claude 3.5 Sonnet as the judge and Claude 3 Haiku for generation, so she should expect different absolute values when she re-runs it on current models.